One month after a buyout, the chief operating officer of a clinic-software vendor has steadied the team and finished assessing each function. She asks what the second month should deliver. In the 100-day post-close plan of the value-creation-plan skill, part of the private-equity plugin in Anthropic's anthropics/financial-services repository, Days 31-60 are called "Plan & Initiate". The skill lists five tasks for this stretch:

- finalize the strategic plan and communicate it to the organization
- launch the top 3-5 value creation initiatives
- begin add-on M&A pipeline development, lining up bolt-on acquisitions
- hire for critical gaps
- implement a new reporting cadence of weekly flash, monthly review and quarterly board

If she has a dozen candidate initiatives, the template calls for launching the top three to five in this window. The phase sits between "Stabilize & Assess" (Days 1-30) and "Execute & Measure" (Days 61-100).